Three specialized agents, named agent-creator, plugin-validator and skill-reviewer, support AI-assisted development when Claude builds a Claude Code plugin with the plugin-dev toolkit. Alongside them, the Skill tool brings in plugin-dev skills as needed, among them plugin-structure, hook-development and agent-development, and TodoWrite records progress in every phase. New skills are meant to stay lean and come with references and examples, an approach called progressive disclosure, while best practices are drawn from how plugin-dev itself is implemented. All of these directions appear as core principles of the `/plugin-dev:create-plugin` command.